**Worked example: planning an order-entry form with Dx Winforms**

Suppose a developer is building a WinForms order-entry screen with DevExpress controls and has added the Dx Winforms plugin, made by DevExpress, to Claude. The screen breaks into parts, and each part lines up with one of the plugin's skills.

The first job is the frame of the form. The devexpress-winforms-layout skill covers LayoutControl, so the developer can ask about table mode for aligned fields, about tabbed groups to separate customer and shipping details, and about size constraints. Free and flow modes, plain groups and runtime customization fall under the same skill, as do docking controls.

Next come the input fields. Because devexpress-winforms-editors covers every editor under DevExpress.XtraEditors, questions about TextEdit, MemoEdit, ComboBoxEdit or LookUpEdit all go there, along with other BaseEdit types such as ButtonEdit, ImageComboBoxEdit and CheckedComboBoxEdit.

The list of order lines calls for devexpress-winforms-data-grid. GridControl can be paired with GridView, BandedGridView, AdvBandedGridView, CardView, LayoutView, TileView or WinExplorerView, and if product categories are hierarchical, the skill also covers the TreeList.

Finally, the developer wants an assistant panel. The devexpress-winforms-ai-chat skill covers the AIChatControl, from NuGet setup and the project SDK change to registering an AI client (OpenAI, Azure OpenAI or Ollama), placing the control on the form, and streaming.